**Having Claude check each analysis when it finishes**

A materials engineer ends every analysis chat by typing "please double-check that," and on busy days she forgets. She wants the check to happen without a reminder.

Auto-review in Claude Science does this. It has Claude check its work when it finishes an analysis in which it ran code. The review compares Claude's answer, figures, and files with the code and output behind them. Claude then tries to fix serious mistakes, which can mean running code again.

The feature is off by default. She turns on **Auto-review** at claude.ai/science, and on Team and Enterprise plans an Owner needs to allow it first. It has a cost: auto-review draws down usage faster, including usage credits, because each review and any fix that follows counts toward usage. The review can also miss things.